While reading network logs, an engineer who maintains her company's internal plugins sees traffic to a host that appears nowhere in the allowlist, and she suspects the list is broken. It isn't: `allowedEgressHosts`, the egress allowlist of Claude Desktop on third-party (3P), has defined exceptions for plugins and hooks.

Inside Claude's virtual machine, a command-line tool that a plugin adds to the sandbox can reach the hosts its plugin declares, whatever the list holds. Outside the virtual machine, the list doesn't limit command hooks or the language servers that plugins add, since Claude Code starts both outside its sandbox. To trace the traffic, she compares the host with the hosts each plugin declares, then looks at command hooks and plugin language servers. Editing `allowedEgressHosts` won't close any of these paths.